# How to Prepare and Descend for Diamonds with the Agent Battle `mining` Skill

These steps follow the `mining` skill from Agent Battle, the Claude Managed Agents workshop demo in Anthropic's `anthropics/cwc-workshops` repository, where an agent controls a Minecraft bot. They cover the tool the bot needs and the trip down to the ore.

**1. Craft an iron_pickaxe.** The skill's recipe is 3 iron_ingot and 2 sticks, combined at a crafting_table that has been placed. This has to happen before any diamond is mined.

**2. Do not substitute a weaker tool.** According to the skill, diamond ore broken with a stone_pickaxe or anything weaker drops nothing, so the iron_pickaxe is a requirement. A diamond_pickaxe is not required.

**3. Choose the depth.** For Minecraft 1.18 and later, the skill puts the peak of diamond ore generation at roughly y = -58. Ignore the older y=11 advice, which dates from before 1.18 and which the skill marks as obsolete.

**4. Descend in one action.** Call `go_near`, which moves the bot toward a position, with the bot's current x and z and a deep y value. The skill's example argument is:

```
{"pos": {"x": <x>, "y": -55, "z": <z>}}
```

Given this call, the pathfinder digs straight down in a single action.

**5. Avoid digging down block by block.** The skill warns against calling `mine_block` on stone again and again to get lower. That method uses up turns, and it also wears down the durability of the pickaxe.